Priya runs the front end for a small online tutoring service and wants a ready-made caption panel she can drop into her React video page. Her sessions already run on the Zoom Video SDK for Web, and she writes in TypeScript.

The partner-built Zoom plugin in the anthropics/knowledge-work-plugins repository has one. Its video-sdk skill's live transcription example includes a component named `LiveTranscription`. It imports `VideoClient` and `LiveTranscriptionLanguage` from `@zoom/videosdk` and accepts two props: the SDK client and a flag saying whether the user is the host.

```typescript
import { VideoClient, LiveTranscriptionLanguage } from '@zoom/videosdk';

interface TranscriptionProps {
  client: typeof VideoClient;
  isHost: boolean;
}

export const LiveTranscription: React.FC<TranscriptionProps> = ({ client, isHost }) => {
  // ...
};
```

Before Priya uses it, live transcription must be enabled on her Zoom account, and the session must have the feature available.